**Anthropic's Knowledge Work Plugins: Purpose and Contents**

Anthropic maintains a GitHub repository, anthropics/knowledge-work-plugins, whose plugins turn Claude into a specialist for a person's role, team and company. They are built for Claude Cowork, a product in which the user sets the goal and Claude delivers finished work. They are also compatible with Claude Code.

A plugin is a bundle assembled for one job function. It gathers four kinds of component: skills, connectors, slash commands and sub-agents. According to the repository's README, a plugin lets a user tell Claude four things: how they like work done, which tools and data to pull from, how to handle critical workflows, and what slash commands to expose. The stated aim is that a team gets better and more consistent outcomes.

Anthropic distinguishes two levels of value. Out of the box, a plugin gives Claude a strong starting point for helping anyone in that role. The real power, Anthropic says, comes when a company customizes the plugin with its own tools, terminology and processes, so that Claude works as if it had been built for that team.

Anthropic open-sourced 11 plugins in the repository and describes them as built and inspired by its own work:

1. productivity
2. sales
3. customer-support
4. product-management
5. marketing
6. legal
7. finance
8. data
9. enterprise-search
10. bio-research
11. cowork-plugin-management